**Does `Sam.Lee+shop@example.com` count as the same address as `samlee@example.com` when matching accounts for Sign in with Claude?**

No. Sign in with Claude (beta) needs an exact comparison between the ID token's `email` claim and the stored address. Dots stay, and so does everything after a `+`. The only change you make is to lowercase the letters A to Z in both strings. Avoid built-in case functions, because they might change other letters too. In Python:

```python
A_TO_Z = str.maketrans(
    "ABCDEFGHIJKLMNOPQRSTUVWXYZ", "abcdefghijklmnopqrstuvwxyz"
)

def same_address(claim: str, stored: str) -> bool:
    return claim.translate(A_TO_Z) == stored.translate(A_TO_Z)
```

Your two addresses still differ after that step, so the stored account doesn't have this user's address. Leave that account unchanged.